A tool definition is one entry in the `tools` array of a Claude Messages API request, written as a JSON object with three fields. The `name` identifies the tool, the `description` says what it does, and the `input_schema` lays out its arguments. Inside the schema, `type` is `"object"`, `properties` describes each argument, and `required` lists the ones that must be supplied.

```json
{
  "name": "get_weather",
  "description": "Get current weather for a location",
  "input_schema": {
    "type": "object",
    "properties": {
      "location": {"type": "string", "description": "City name"}
    },
    "required": ["location"]
  }
}
```